`budget` is the field that sets a hard spend cap on a session in Claude Managed Agents (beta header `managed-agents-2026-04-01`). It appears in the body of `POST /v1/sessions` as an object with `"type": "limit"` and a `max_list_cost` made of an `amount` and a `currency`. Because the amount counts cents, the value below caps the session's spend at $25.00.

```json
"budget": {
  "type": "limit",
  "max_list_cost": { "amount": "2500", "currency": "USD" }
}
```